Hiro runs his side projects on Fly and would like his research agent to live there as well. The agent comes from the Claude Cookbook's "Hosting your agent" notebook, uses the Claude Agent SDK in Python, and already works under Docker on his laptop.

Fly Machines accepts the same `hosting/Dockerfile`, so only the deploy commands change. From the `claude_agent_sdk/` directory he runs:

```bash
fly launch --dockerfile hosting/Dockerfile --no-deploy
fly volumes create data --size 1
fly deploy
```

The first command launches from the Dockerfile without deploying yet, the second creates a volume named `data`, and the third deploys. The agent is exposed on port 8000 and Hiro gets a URL. Conversations are stored under `/data`, so storage has to be mounted at that path for sessions to persist.